A developer at an e-learning company proposes telling the team that an empty list of flagged sessions proves the course-building agents behaved well. The agents run on self-hosted Claude Managed Agents, and the list comes from risk detection, the daily session review performed by Claude Haiku 5.5.

Risk detection has limits that undercut the claim:

- Claude can miss risky behavior.
- Claude can flag a session by mistake.
- Checks skip very large sessions.
- Some servers can't run risk detection at all.

An empty list therefore doesn't establish that nothing risky happened, and a flag deserves a look at the evidence shown in the finding. Before planning around the feature on another server, the developer should check its availability there. Permission policies, credential vaults, and the egress gateway can run alongside risk detection.